The "show how the coach got there" panel on a chess training site is blank. The PHP backend calls Claude Opus 5.6, the move advice arrives correctly, yet the reasoning text meant for the panel is an empty string.

Nothing is broken. In the Claude API, the `display` setting of extended thinking controls whether thinking text is returned. On Fable 5, 5.1 and 5.2, Mythos 5, 5.1 and 5.2, Opus 4.7 and later, and Sonnet 5 and later, `display` defaults to omitted, which leaves the thinking text empty. Visible text is opt-in. With the Anthropic PHP SDK, the developer adds `'display' => 'summarized'` inside the `thinking:` array:

```php
$message = $client->messages->create(
    model: 'claude-opus-5-6',
    maxTokens: 16000,
    thinking: ['type' => 'adaptive', 'display' => 'summarized'],
    messages: [['role' => 'user', 'content' => $position]],
);
```

The panel can then print `$block->thinking` from each thinking block in `$message->content`.